**Q: When is the Code Review Plugin worth running, and when should I not bother?**

The README for Anthropic's Code Review Plugin recommends `/code-review` for all pull requests with meaningful changes, PRs touching critical code paths, PRs from multiple contributors, and PRs where guideline compliance matters. It advises against using the command for urgent hotfixes that require an immediate merge. It also lists closed or draft PRs, trivial automated PRs and PRs that were already reviewed as cases not to use it, though the command skips those automatically. The urgent hotfix is the one case on that list not marked as automatically skipped.